Seeing a reply mode in a channel read from the Claude Tag API (beta, Claude Enterprise only) doesn't show that anything is stored on that Slack channel. When a person picked the reply mode in Slack, Claude Tag doesn't treat it as stored, and the same goes for the model that a code channel begins with. This matters for a channel that started without settings, such as one set up by adding Claude in Slack, by Claude's first use, or by a request that carried none. Until someone stores a setting or attaches a Bundle, that channel stays eligible for replacement, which changes its `slch_` ID.